Whether a developer works with the Claude API, with Claude Platform on AWS, or with Claude Models on Google Cloud (Anthropic managed), an agent session can be given its own fresh Linux container. All three platforms mark this capability as beta. It is configured through an environment with `type: cloud`, and its name is cloud sandboxes, part of Claude Managed Agents.